Cached text can be unchanged and a Claude API request can still need a fresh cache entry. That happens when the call uses a different `tool_choice` than before, or when images appear in or disappear from any part of the prompt. While tracking down such misses, verify as well that the thinking configuration and `output_config.effort` are the same across calls. Keeping all four consistent is a standard troubleshooting step for prompt caching.